**Q: Okay, `IZoomVideoSDKDelegate` has more than 80 methods and my eyes are glazing over. Which ones actually matter most for a Windows Video SDK app?**

The Zoom plugin for Claude includes a delegate methods reference for the Windows Video SDK, and it singles out ten callbacks as the most important. Three concern the session lifecycle: `onSessionJoin`, `onSessionLeave` and `onError`. Two concern users: `onUserJoin` and `onUserLeave`. Video has two, `onUserVideoStatusChanged` and `onVideoCanvasSubscribeFail`. The remaining three are `onUserAudioStatusChanged` for audio, `onChatNewMessageNotify` for chat and `onUserShareStatusChanged` for screen share. The shortlist tells you where most basic logic goes; the same reference states that all 80+ methods must still be implemented, even if empty.